The workflow program is what steers a Claude Managed Agents workflow run (beta) from step to step. It is the program that the session's agent wrote to run many agents. Each of those agents returns its result to the program, not to the agent that the session runs. The program then determines which agents run next and writes the prompts for them.